Carrying one chat across several turns in Python means reusing a single list for the whole conversation, because the Claude API doesn't remember earlier messages. A clothing shop's app does this for a customer's two messages about a rain jacket:

```python
history = []

ask(history, "My rain jacket from order 4821 was delivered on November 2. "
             "It's unworn, but a size too small.")
response = ask(history, "Can I still return it?")
```

Both calls receive the same list, which begins empty as `history = []`. The function they call, `ask`, is a helper that the app writes for itself.